A review count can cover everything in a period or only what was readable, and an owner is told which applies. In one worked case, the Yelp line reads "Yelp (web, partial)" with the remark "page shows most recent only," since pagination on the public page left older reviews unreadable. The owner's downloaded Google export, by contrast, is complete for the reporting window. These completeness notes appear in the Okonkwo Mechanical example report that ships with the review-reputation skill of Anthropic's small-business plugin.